**How to walk a skill's folder tree over MCP**

These steps are for an MCP client that uses `resources/directory/read` from SEP-2640, the Skills Extension (Final, created 2026-04-23). They apply only when the server has declared `directoryRead: true` for the `io.modelcontextprotocol/skills` extension.

1. Send the URI of a directory resource, meaning a resource with `mimeType` `inode/directory`.

```json
{
  "jsonrpc": "2.0",
  "id": 7,
  "method": "resources/directory/read",
  "params": { "uri": "skill://pdf-processing/templates" }
}
```

2. Read the `resources` array in the result. Its items are the same `Resource` objects that `resources/list` returns.

```json
{
  "jsonrpc": "2.0",
  "id": 7,
  "result": {
    "resultType": "complete",
    "resources": [
      { "uri": "skill://pdf-processing/templates/invoice.md",
        "name": "invoice.md", "mimeType": "text/markdown" },
      { "uri": "skill://pdf-processing/templates/purchase-order.md",
        "name": "purchase-order.md", "mimeType": "text/markdown" },
      { "uri": "skill://pdf-processing/templates/regional",
        "name": "regional", "mimeType": "inode/directory" }
    ]
  }
}
```

3. Check for `nextCursor`. If the result includes it, repeat the request and pass that value as the optional `cursor` parameter to get the next page, just as with `resources/list`.

4. Descend one level at a time. A result covers every direct child, with files described by their ordinary resource metadata and subdirectories marked `inode/directory`, but it never recurses. To see inside `regional`, call the method again with `skill://pdf-processing/templates/regional`.

5. Accept an empty `resources` array as a valid answer. It means that the directory is empty.

6. Do not call the method on a file. Passing `skill://pdf-processing/templates/invoice.md` brings back error `-32602` (Invalid params), because that URI exists but is not a directory resource. A URI that does not exist gets the same error, which is also the code `resources/read` uses for unknown resources.